Rather than hope each repository carries the right rules, Omar wants Claude Code on every company machine to refuse `curl` and to stay out of a project's `.env` file and secrets folder. Deny rules in managed settings, the configuration that administrators deploy as `managed-settings.json`, do this:

```json
{
  "permissions": {
    "deny": [
      "Bash(curl *)",
      "Read(./.env)",
      "Read(./secrets/**)"
    ]
  }
}
```

The first rule denies curl commands, and the other two deny reads of `.env` and of the `secrets` folder. Omar should know two limits. The Bash rule matches commands as Claude writes them, just as `Bash(git push *)` doesn't match `git -C . push`. The `Read` rules cover the file tools and the file commands Claude Code recognizes; some Bash commands, such as `grep -r` run from the containing directory, can still read a covered file.